In a post-incident review, a tax-preparation startup asks why its receipt categorizer broke while the team was busy upgrading something else. The engineers had queued migrations in the order the announcements arrived: first the advice feature on Claude Opus 3, then the categorizer on Claude Sonnet 3.5.

Announcement order did not match retirement order. Claude Opus 3 (`claude-3-opus-20240229`) was deprecated, meaning still functional but no longer recommended, on June 30, 2025, and was retired on January 5, 2026. The two Claude Sonnet 3.5 versions, `claude-3-5-sonnet-20240620` and `claude-3-5-sonnet-20241022`, were deprecated later, on August 13, 2025, yet were retired earlier, on October 28, 2025. Requests to a retired model fail.

The team now sorts its queue by retirement date on Anthropic-operated platforms. The recommended replacements are `claude-opus-4-8` for Claude Opus 3 and `claude-sonnet-5-5` for both Claude Sonnet 3.5 versions.